# Worked example: moving a team's Claude Code traffic to Claude apps gateway

A platform team prefers to route Claude Code inference through its own cloud provider. It adopts Claude apps gateway, a self-hosted service between Claude Code clients and upstreams (the model providers that serve inference).

**Confirming the fit.** The gateway is meant for organizations that must, or prefer to, send inference through their own cloud provider. Had the team lacked that preference and wanted SCIM provisioning or Claude Code on web and mobile, Claude Enterprise might have suited it better.

**Moving the settings.** The team's server-managed settings were defined in the claude.ai admin console. Sessions signed in through the gateway do not fetch those, so the team re-creates them in the gateway's `managed` block. It omits `forceLoginMethod` and `forceLoginOrgUUID`, because placing them in that block makes some signed-in sessions exit at startup.

**Wiring up telemetry.** The team configures two destinations in its own observability stack. With no extra choices, both receive OpenTelemetry Protocol (OTLP) metrics that include token counts, model, and user identity. The team opts one destination into logs and traces. That opt-in is per destination, so the other continues to receive metrics only.

**Changing providers later.** The first deployment uses Amazon Bedrock. Some time afterward the team adds Microsoft Foundry as a second upstream and sets the failover order between the two. Claude Code keeps sending Anthropic Messages API requests to the gateway, which translates them for whichever upstream it uses. Developers reconfigure nothing, and the same would hold for a change of region or of failover order.